**Can I drop the `<2` from the Python Bedrock install line? It looks like leftover clutter.**

Leave it in if you call Claude models numbered 4.6 or lower. The install command for the Anthropic Python SDK on Amazon Bedrock's `bedrock-runtime` endpoint is:

```bash
pip install -U "anthropic[bedrock]<2"
```

The `<2` bound keeps you on the last major version before API version `2026-10-21`. The latest SDK sends `2026-10-21` by default, also through Bedrock. Models numbered 4.6 or lower don't support that API version on Bedrock, and requests that send it to them can return a 400 error.

Carry the version constraint into whatever place your project installs the SDK from, so a later install doesn't upgrade past it.